Before each deploy, an engineer at a ticket-resale marketplace exports every note his pricing agent has saved and zips the lot as a backup, in case a bad change needs undoing. The zip misses anything that was written and overwritten between deploys.

Claude Managed Agents memory stores, in public beta under the `agent-memory-2026-07-22` header, already keep that trail. A store holds text files called memories that persist across sessions, and each mutation to a memory creates a memory version: an immutable snapshot with a `memver_...` ID. Versions accumulate for the lifetime of the parent memory and serve both audit and rollback.

To restore earlier wording with the Python SDK, he reads the old version and writes its text back:

```python
version = client.beta.memory_stores.memory_versions.retrieve(
    version_id, memory_store_id=store.id
)
client.beta.memory_stores.memories.update(
    mem.id, memory_store_id=store.id, content=version.content
)
```

That update is itself a mutation, so it adds another version.